**The first running result is an acknowledgment, not output**

The first running result of an async call on the Claude API (the initial `tool_result` with `"status": "running"`) should be a few words saying that the work is still in progress. Two things stay out of it. One is text from sources your application doesn't control. The other is anything resembling a final outcome, which can lead Claude to consider the call finished. The work's output belongs in late results, the `tool_result` blocks sent afterward for the same call.